**Q: I saw `fable` used as a model name in someone's TypeScript Agent SDK code and assumed it was a placeholder. Is it real, and which SDK version knows about it?**

It is a real alias. Version 0.3.170 of the Claude Agent SDK for TypeScript added the `claude-fable-5` model and the `fable` alias to the SDK's model types. `claude-fable-5` is the full model name, and `fable` is the short alias that arrived with it.

If your project pins an SDK version older than 0.3.170, its model types predate both names, so upgrade to 0.3.170 or later to have them included. Anthropic's announcement of the model is at https://www.anthropic.com/news/claude-fable-5-mythos-5.